The "Scope Issues" page is a troubleshooting file in the OAuth skill of the Zoom plugin, a partner-built Claude plugin in Anthropic's knowledge-work-plugins GitHub repository. It is located at `partner-built/zoom-plugin/skills/oauth/troubleshooting/scope-issues.md`. The page is brief: it lists common Zoom OAuth error codes as the range 4700-4741 and does not explain individual codes. For specific error details it sends the reader to `../references/oauth-errors.md`, meaning the `references/oauth-errors.md` file of the same OAuth skill, which it calls the complete error reference.